**Longer goals and an audit of writing-style rules**

Writing-style rules like "sacrifice grammar" make Claude's writing worse, according to the Claude Code changelog, and since version 2.1.354 they are found by `/doctor prompt-audit`, which also began checking saved memories. That release doubled a character limit too, from 4,000 to 8,000, for the `/goal` command. With `/goal`, Claude now ends its work sooner after meeting the goal, and reports the case where nothing but a limit, for example "or stop after 20 turns", brought it to an end.